Showing "paused: budget reached" whenever a dynamic workflow run pauses would be a guess. Claude Managed Agents (beta) tells the client which run paused but leaves out why, and the session budget is only one possible cause. A label such as "paused" is all the notification supports without other information. The platform's own word for this state is `idle` rather than "paused", which explains the name of the event to listen for: `workflow_run.status_idle`.